**Where Anthropic's framework for competitive landscape decks lives**

Building a slide deck that maps a competitive landscape involves positioning companies in their market, examining individual competitors in depth, comparing them and drawing a strategic synthesis. Anthropic has published a framework for that work in its anthropics/financial-services repository on GitHub. It ships as one of the skills of the Market Researcher agent plugin, at the path `plugins/agent-plugins/market-researcher/skills/competitive-analysis/SKILL.md`, and its front matter gives the name:

```yaml
name: competitive-analysis
```